Uptime is often the main concern when a service calls Claude through Amazon Bedrock's `bedrock-runtime`. Bedrock can send every request toward whichever region has spare capacity, giving the highest availability without any surcharge on price. The approach works best if the application is flexible about data residency, because the routing is dynamic. This behavior belongs to global endpoints, the option Anthropic recommends over regional endpoints for such workloads.